The goal in the math-proof plugin's siege skill is not fixed after round 1. At any later plan step, the judge sub-agent that directs the rounds may write a new OPEN [GOAL] line in the claims ledger, and that statement is the goal from then on. There are two reasons to do so: replacing the goal or raising it. The plan brief that instructs the judge adds that this freedom "is no reason to aim low in round 1."